**Q: I'm sketching a React widget for the Claude Agent SDK email agent demo, following its UI state design. What gets passed into my component, and how would a button in it make something happen?**

Under the demo's undated UI state proposal, a component receives `ComponentProps`, a TypeScript interface with exactly two members:

```typescript
interface ComponentProps<T = unknown> {
  state: T;
  onAction: (actionId: string, params: Record<string, unknown>) => void;
}
```

`state` is the UI state the component renders, typed by the generic `T` (`unknown` if you supply nothing). `onAction` is what your button would call: pass the ID of an action and an object of parameters, and the component triggers that action. It returns `void`, so the call hands no result back to the component. This interface is part of a proposal whose checklist items are unchecked.